Lena estimated two days to let Claude work with her agency's GitHub account. Then she started listing what GitHub does: repositories, pull requests, issues, projects, and much more. Her to-do list of tools kept growing:

```
get_repos()
list_repos()
create_repos()
search_issues()
update_issue()
create_issue()
get_issue()
create_file()
```

Every entry needs its own schema and its own function, and all of that code has to be written, tested, and maintained.

This integration workload is the problem that Model Context Protocol (MCP) solves. MCP is a communication layer that provides Claude with context and tools. Someone else creates an MCP Server for GitHub, a wrapper that contains the necessary tools and functions. Lena's server becomes an MCP Client that connects to it, so she no longer builds a schema and function for each item on her list.